When your own mod's `settings.read` hook refuses Claude Code's request for settings, Claude Code discards every hook's value and logs `settings.read: refused to the engine`. You can tell the refusal is yours because the logged reason is a string in your code. Repair it by answering rather than denying for reads that come from Claude Code: the hook should return `{ value }` in that case. What shows the hook that Claude Code is the reader is `next.origin`.